`ajs_anonymous_id` and `ajs_user_id` are Anthropic's first-party analytics cookies, used for performance and analytics on anthropic.com and claude.ai for 1 year. The analytics category also holds various Google Analytics cookies and four LinkedIn cookies on anthropic.com and claude.ai. `li_giant` (7 days) and `oribi_cookie_test` (session) serve conversion tracking analytics, while `oribili_user_guid` (1 year) and `ln_or` (1 day) serve analytics. Analytics cookies are not necessary to deliver Anthropic's Services.